A journal's submission dashboard has a small length badge that Amara, its front-end developer, wants filled early. The number comes from a tool call with this shape:

```json
{
  "abstract": "This paper presents a novel...",
  "meta": {
    "word_count": 847,
    "review": "This paper introduces QuanNet..."
  }
}
```

The badge stays blank until the long review is finished too. The cause is default tool streaming in the Claude API, which buffers chunks until a whole top-level key-value pair is complete. `word_count` is nested inside the top-level `meta` object, so it waits for all of `meta`.

Fine-grained tool calling removes that wait. After Amara sets `eager_input_streaming` to `True` on the tool, chunks are sent as Claude generates them, and `word_count` might arrive much earlier in the stream, before `meta` is completed. Since the feature disables the API's JSON validation, her code must handle invalid JSON.